**A formula that double counts prompt cache tokens**

*A teammate's query on our Claude OpenTelemetry spans computes input as `gen_ai.usage.input_tokens` plus cache reads plus cache writes. I'm reviewing it. Approve?*

Ask for a change, because the formula counts cached tokens twice. On spans from the Claude API and the Anthropic SDK, `gen_ai.usage.input_tokens` already contains the tokens read from the prompt cache and the tokens written to it. Remove the cache attributes from the sum and use `gen_ai.usage.input_tokens` alone for input, with `gen_ai.usage.output_tokens` for output. While reviewing, also confirm that the query is limited to the right spans, since a request's tokens can be on several of its spans.